**The cheapest route to a 1M token context window**

Four Claude models offer 1M tokens of context together with 128K tokens of synchronous output, so base price can break the tie. Per million input / output tokens, Claude Fable 5.2 charges $8 / $40, Claude Opus 5.6 charges $4 / $20, and Claude Sonnet 5.6 charges $2 / $10. The fourth starts from $0.10 / $0.50, rising to $0.50 / $2.50 for prompts over 100,000 tokens, and stays the lowest in both tiers. That model is Claude Haiku 5.5.